**Beginner question: my platform sends all its customers' traffic to Claude under one organization. Can Anthropic tell those customers apart?**

User profiles are the way to tell it. Anthropic launched them on October 20, 2026, so that you can say which of your end customers each Claude API request is for. They come with the `/v1/user_profiles` endpoints, which the SDK and the `ant` CLI support.

The benefit applies if you operate a platform or gateway, or resell API access. Once requests are tied to end customers, a safety enforcement action from Anthropic, such as a restriction or a ban, can apply to one end customer instead of your whole organization. Your platform fits that description, since many customers share your organization.